# Feature request: a "Refresh now" action for Linked billing support staff

**Request.** Support wants to renew one customer's OAuth access token on demand. Our refresher uses Anthropic's Python sample for Linked billing, under the Claude Platform OAuth beta.

**Assessment.** The function already supports this:

```python
def refresh_connection(connection_id: str, *, force: bool = False) -> tuple[str, int]:
    with connection_locks[connection_id]:
        tokens = load_tokens(connection_id)
        if tokens.on_hold:
            raise hold_error(connection_id, f"Reason: {tokens.hold_reason}.")
        if not force and tokens.expires_at - time.time() > REFRESH_MARGIN_SECONDS:
            return tokens.access_token, tokens.expires_at
        ...
```

A plain call returns the stored token and expiry until 600 seconds or fewer remain. The action would call `refresh_connection(connection_id, force=True)`, with `force` passed by keyword. The scheduled job still has to run more often than every 10 minutes per customer.

**Requirement: app credentials.** The process that makes the call must be able to authenticate our app to `auth.claude.com`. The JSON body holds `client_id` (our `clid_` ID), `client_assertion_type` with the value `urn:ietf:params:oauth:client-assertion-type:jwt-bearer`, and `client_assertion`, a JWT read from the path in `CLIENT_ASSERTION_FILE`. Alongside them go `grant_type: "refresh_token"` and the customer's current `refresh_token`.

**Limit: held connections.** A hold means that the refresh token might already have been used. The hold check sits above the `force` check, so forcing can't bypass it.

**Display.** Show the `RefreshOnHoldError` text as is. It identifies the connection and one cause: the stored reason, "A refresh got no usable answer.", "Two refreshes got no answer.", "The second refresh failed.", "The refresh returned invalid_grant.", or new tokens that could not be saved after a successful refresh.

**Rejected.** A "Try again" button on that error is out, as is catching it in a loop. Whatever the cause, resending the refresh token can end the customer's link.